A cleanup job at a game studio lost its network connection halfway through retiring forty bot identities. Mei, who maintains the job, cannot tell which requests went through. She considers keeping a local ledger of finished IDs so that nothing gets processed twice or has its retirement time overwritten.

Repeat calls are already safe. In the Claude API, archiving a service account (a named non-human identity in an organization) is idempotent. Calling `POST /v1/organizations/service_accounts/{service_account_id}/archive` on an account that is already archived returns that service account with its original `archived_at` timestamp.

Mei can rerun the whole list, authenticated with an `org:admin`-scoped OAuth access token rather than an Admin API key. Accounts archived in the first run come back with the `archived_at` they already had. Any account still targeted by a live federation rule is rejected with HTTP 400.